**Someone archived our environment in the Claude Console. Will the next `ant apply` just recreate it?** *The YAML file is still in the repo, unchanged.*

Only if you tell it to. `ant apply`, the `ant` CLI command that syncs Claude API resources with files, stops when a managed resource was edited, archived, or deleted outside those files. The plan ends with `This plan cannot be applied:` followed by the reason, and the command exits with `refusing to apply`.

To proceed, pass `--force`:

```bash
ant apply --force
```

The flag overwrites an outside edit with what your file says, or creates a replacement resource. Read the stated reason first, since changes other people made outside the files get overwritten as well.